`transactionHash` combined with `dateType=All%20time` is the pairing that the tres-ledger-link skill prescribes for pinning a single just-created transaction in the TRES Finance ledger. The skill, part of the TRES Finance plugin for Claude Code, gives the purpose as making a pending or backdated row show immediately. The hash is written after `transactionHash=`, and the date mode is set like this:

```
dateType=All%20time
```